`skills.create`, `skills.delete` and `skills.update` belong to just two predefined IAM roles on Claude Models on Google Cloud (Anthropic managed), `roles/claude.admin` and `roles/claude.user`. A whole skill is created under `skills.create` with `POST /v1/skills` and removed under `skills.delete` with `DELETE /v1/skills/{skill_id}`, while `skills.update` governs its versions. The read-only pair is more widely held: `skills.get`, for reading skills and their versions, and `skills.list`, for `GET /v1/skills`, are also in `roles/claude.viewer`.